**Is there a setting that makes Claude use fewer or more tokens on an answer?**

Yes, the Claude API calls it effort. Effort governs the number of tokens that Claude spends producing a response, so it is the setting to adjust when you want to change that spend.

Don't assume that a level behaves identically everywhere. Every Claude model has its own calibration for the effort levels, so token counts that you measured for `high` on one model can't simply be carried over to another. When you switch models, send the same prompts at each level again and compare the results on the new model.